**Is there a toggle somewhere to give Claude OneDrive but keep SharePoint off? I've looked everywhere.**

You haven't missed it. Claude's Microsoft 365 connector has no separate setting for OneDrive files or for SharePoint files. Its file search needs permissions that cover both services: `Files.Read.All`, `Files.ReadWrite.All` or `Sites.Read.All`.

For work or school accounts, the available restriction treats the two together. Revoking `Files.Read`, `Files.Read.All`, `Files.ReadWrite.All`, `Sites.Read.All` and any other Files or Sites permission in your grant through the Microsoft Entra Admin Center blocks file search, folder search, file reads and file write tools across OneDrive and SharePoint.